**Code review: an unlink job and its error handling**

The change under review unlinks a Linked billing customer (Claude Platform OAuth, beta) through the Claude API's unlink endpoint, using cURL. `ANTHROPIC_AUTH_TOKEN` holds the access token of the app's operator service account. The author's notes say that a `404` is logged as "profile missing" and that every `503` is retried indefinitely.

```bash
curl https://api.anthropic.com/v1/user_profiles/uprof_01HV9Z/unlink \
  -H "authorization: Bearer $ANTHROPIC_AUTH_TOKEN" \
  -H "anthropic-version: 2026-10-21" \
  -H "content-type: application/json" \
  -d '{}'
```

**Comment 1: no beta header.** Add `-H "anthropic-beta: user-profiles-search-2026-08-30"`. Without it, this endpoint returns `404`, the same status it gives for a user profile that doesn't exist, so the log message would mislead. The status check, `GET /v1/user_profiles/{id}`, behaves differently: it gives `400` for a missing beta header and `404` for a nonexistent profile.

**Comment 2: empty body.** The unlink endpoint returns `400` if `oauth_app_id` is missing or doesn't have the form of a client ID. Send it like this: `-d '{"oauth_app_id": "clid_01ABcDeFgHiJkLmNoPqRsTuV"}'`. The status check also returns `400` for a malformed `oauth_app_id`.

**Comment 3: the retry loop.** Retrying with backoff is the right response to a `503` from the status check. Here, a `503` means that only some of the customer's connections might have ended. A connection is the record tying the customer's Claude organization to the profile. Send a revocation request to `auth.claude.com` for each `connection_id` stored before the failed call. That works at any time, and it leaves alone any connection the customer made since.